# Letter to a new teammate: how our Claude API setup assistant talks to users

Welcome aboard. You are inheriting an agent that helps people configure new projects, and much of your work will concern how it feels to use. Two kinds of control shape that experience: request parameters and tools.

On the request side we send `thinking: {type: "adaptive"}`, using a model that supports it. You will look in vain for a thinking budget in our configuration. With adaptive thinking Claude works out, request by request, whether to think and how much, so no number needs tuning.

When users say the assistant talks too much before doing anything, turn to `output_config: {effort: ...}`, the parameter that trades thoroughness against token efficiency. A lower value trims the preamble and shortens confirmations. Expect the tool calls to change as well: there will be fewer of them, and they will be more consolidated. Review both effects before you ship a change.

The tool side handles moments when the assistant needs a decision, such as which framework to install. We made asking a question into a dedicated tool, a tool defined for one action with typed arguments that our harness (the code executing Claude's tool calls) can read. Actions that benefit from custom UI are good candidates for this treatment. We borrowed the idea from Claude Code, where the question tool renders as a modal and lays out the options. That tool also blocks the agent loop until the person answers, and ours does too, so no installation begins while the choice is still open.

Keep the two controls distinct in your mind. Effort adjusts how much the assistant says and does. The dialog and the pause come from the tool and the harness.